viaNexus vAST offers what viaNexus calls "Zero-Redeploy Dataset Upgrades." A client connects once via standard MCP (Model Context Protocol) protocols. After that, stock market, corporate event and macro data subscriptions can be expanded through the viaNexus console, and viaNexus states that doing so requires zero changes to the client's code.